Dana runs a small freight brokerage and already does much of her daily writing and planning in Claude. When an unfamiliar trucking company offers to haul a load, she wants to check it without leaving the conversation. She asks a colleague whether anything lets her do that.

Her colleague points to FlitIQ — FMCSA Carrier Intelligence, a plugin listed in the Claude marketplace. With it, a user can look up U.S. motor carriers, check CSA safety scores, verify insurance, and save carriers to their FlitIQ pipeline, all from inside Claude. Those four jobs match what Dana wants to do when a new company calls.

There is one condition she has to meet first: the plugin requires a FlitIQ Pro or Team subscription. With that subscription in place, she can add the plugin from its marketplace listing, which has an "Add to Claude" link.